**Q: What order do the early EFS onboarding steps go in, and does every platform do them the same way?**

For most platforms offering Enterprise Frontier Safeguards (EFS) on Claude Platform, onboarding a customer starts with three steps in this order:

1. Check that the customer is eligible.
2. Create the customer's user profile and mark it as eligible.
3. Wait for Anthropic's approval.

One group of platforms skips them. If Anthropic has told you that your customers apply directly, a separate flow for a customer who applies to Anthropic replaces all three steps. In that case you have no use for Anthropic's eligibility list or for the matching script, the two tools that the standard eligibility check relies on.